**`permissions.deny` for subagent types**

`permissions.deny` in Claude Code settings is the way to block specific subagent types while leaving all others available. It is the alternative to the `Agent(agent_type)` syntax in an agent's `tools` field, which works from the other direction by naming the types an agent may spawn, as in `Agent(worker, researcher)`. Choose `permissions.deny` when the types you want to name are the ones to exclude.